Federated agent access is a Claude Tag feature for authenticating Claude to an organization's own systems. In Slack channels, Claude Tag works under its own agent identity and doesn't act as any particular person. Federated agent access gives that agent identity a way to prove itself: it presents a short-lived, signed identity token, so the organization doesn't have to store a credential in Claude. Federated connections don't work in one-to-one direct messages from members who have connected a Claude account, because those run under the individual's own account.